Suspecting a stale cache, a developer at a catering company appended a random number to the URL of a status script. An administrator had just turned on directory sync (SCIM) for Claude Enterprise, and the script still printed "Off". The cache-busting trick produced a 400 error.

The Compliance API Security posture endpoint, `GET /v1/compliance/organizations/{organization_id}/security_posture`, accepts no query parameters, which accounts for the 400. There is also no saved result to get around: the endpoint evaluates every control at the time of the call and stores nothing from it. The old value can come from a short delay, because a change from the last few minutes might not show.

The developer should remove the parameter, wait several minutes, and send the plain request again, then read `current_value` on the `directory_sync_enabled` entry. Tight polling risks a 429, as the endpoint has a lower rate limit than the shared Compliance API limit.